When Hana, a wedding planner, asked her old AI assistant what it knew about her, she got three vague sentences. She wants everything before moving to Claude.

Claude's memory import flow displays a recommended prompt to run in the other service. It asks that service to list every stored memory and any context learned from past conversations in a single code block, with each entry in this format:

```
[date saved, if available] - memory content
```

The prompt covers instructions about how to respond, personal details, projects, goals and recurring topics, tools, languages and frameworks, preferences and corrections, and any other stored context. It asks for her words verbatim where possible, and it says, "Do not summarize, group, or omit any entries." After the code block, the service is asked to confirm whether the set is complete. Hana then pastes the result into Claude's experimental import flow.